At a coin auction house, a developer is writing one helper function that attaches lot photos to Claude requests and keeps forgetting which keys belong together. In the Messages API, an `image` block describes where its picture comes from in a `source` object, and each of the three source types carries different fields. As Python dictionaries:

```python
embedded = {"type": "base64", "media_type": "image/jpeg", "data": encoded_photo}
hosted = {"type": "url", "url": photo_url}
uploaded = {"type": "file", "file_id": uploaded_file_id}
```

The first form puts the base64-encoded image inside the request body and states its media type. The second points to an image hosted online. The third names an image stored earlier through the Files API, using the `file_id` that the upload returned. The helper should produce only the first form on Amazon Bedrock and Claude Models on Google Cloud (Google managed), where URL and file sources are unavailable.